A retail company runs its Claude workloads through Amazon Bedrock, and its architect, Oluwaseun, wants to build agents there in TypeScript. His team has been maintaining its own agent plumbing on the assumption that the SDK offered no managed option for that platform.

That assumption stopped being true with version 1.16.0 (2026-12-01) of the Anthropic TypeScript SDK, which added support for Claude Managed Agents on Amazon Bedrock. The practical step is to check the SDK version pinned in the project and move it to 1.16.0 or later before starting the Managed Agents work on Bedrock.

Version 1.16.0 also added the `storage_not_ready` error code. Since the team's error handler lists the codes it knows, Oluwaseun asks for `storage_not_ready` to be added as part of the same upgrade.